When several MCP servers share one authorization server entry in self-hosted Claude Managed Agents, extra scope values opened for one of them are open to all of them. Provided that the OAuth authorization server allows it, each MCP server under the entry can return an `insufficient_scope` error and add those values, which go beyond the credential's scope, to any agent's token without a person's approval. The values come from the `allowed_step_up_scopes` list in the `agent_identity.wag.authorization_servers` entry, which is unset by default.